While drafting next year's budget, a finance partner for a security department needs to know how a new AI security tool is sized and whether the company must commit to a huge amount up front. The tool is Tenable Hexa AI, and its capacity is measured in tokens. Capacity starts at 10M tokens a month, and it is added in 1M-token packs. So the smallest starting point is 10 million tokens monthly, and a team that needs more grows in steps of one million tokens. The product's Claude Marketplace listing presents this under the heading "Buy only what you need." For the budget, the finance partner can plan around the 10M monthly starting level plus however many 1M packs the team expects to add.